Priya maintains a small web shop. Dozens of times a day she approves the same harmless test command for Claude Code, and she worries that one day she will click through something destructive out of habit.

Claude Code's `permissions` setting sorts tool uses into rules for exactly this case. `permissions.allow` approves the listed tool uses without a prompt, so her test command belongs there. `permissions.ask` prompts before the listed tool uses, which suits actions she wants to see first. `permissions.deny` blocks the listed tool uses. A fourth key, `permissions.defaultMode`, sets the default permission mode for new sessions.

All of these keys can go in any settings file: user (`~/.claude/settings.json`), project (`.claude/settings.json`), local (`.claude/settings.local.json`), or the managed settings that an organization deploys. Priya puts the shop's rules in the project file and her personal ones in the user file.